Engineers at a chess-tutoring company use Claude Code through Claude Platform on AWS, alongside the product's own API traffic. Their manager searches the web dashboard for a screen devoted to the coding tool and can't find one.

The **Claude Code** page is not available in the Claude Console on Claude Platform on AWS. Claude Code usage shows up on the general **Usage** page, so that is where the manager should look. **Usage** displays token usage by model, workspace, and dimension, covering the tutoring product's requests too.

If he asks an engineer to run something and checks immediately, the numbers may not have moved yet: data can take a few minutes to appear after a request. Either Console role works for this, since Developer grants read access to usage information and Admin grants access to all available pages.